A deploy script for an event-catering planner swaps the second-opinion model for every conversation at once, open ones included. The planner uses the advisor tool (in beta), where an executor model consults an advisor model, and it is moving to Claude Fable 5.2.

A Claude Fable 5.2 executor does need the advisor's `model` set to `claude-fable-5-2` or `claude-mythos-5-2`. Timing is the problem. That `model` value lives in the advisor tool definition, so changing it is an edit to `tools`. Claude Fable 5.2 runs a prefix check that catches such mid-conversation edits, and a request that sends earlier thinking blocks back after the change returns a 400 error.

The script should apply the change to new conversations only. The exception is setting `thinking.block_binding.prefix_mismatch_behavior` to `"drop_block"`, with the `thinking-binding-controls-2026-08-01` beta header, which discards the affected reasoning. It is a stopgap that can raise output tokens.